**Q: Before I book GPU time: how long did the control run in the Binder Gauntlet back-tests actually take?**

It took under an hour on one data-centre GPU. That figure, from binder-gauntlet/backtests.md in Anthropic's anthropics/life-sciences repository, is for the 26 public sequences of the page's section 1, which were run through the structure-prediction screen against the PD-L1 sample target. The screen consisted of ESMFold2 in its fast single-sequence configuration, ESMFold2 in its full configuration with the target's alignment, and Protenix with the target's alignment, at five seeds per program on a 115-residue PD-L1 construct. The programs were run in accelerated open builds.